**Q: Will anyone be warned before a team's shared Claude budget runs dry, or do I have to keep checking the settings page?**

Alerts go out automatically. On Claude Enterprise plans, when a pooled group budget (a group's shared monthly amount, in beta) reaches 50%, 75%, 95%, and 100% of its monthly amount, two things happen. Everyone with the Billing permission gets an email, and a notice for that group appears on the admin home page.

Click "View group" in the notice to go to the group's row, where the row menu's "Edit limits" option lets you change the amount. Dismiss the notice once you've acted on it.